**I assumed DeBank rolls all my ETH into one total across chains. Is that how its token list works?**

According to the tres-asset-balance-validation skill in the TRES Finance plugin for Claude Code, it is not. The skill states that DeBank's `all_token_list` endpoint returns separate per-chain entries for native tokens such as ETH and BNB and does not aggregate them. Each entry has a `chain` field, with values such as `"eth"`, `"arb"` or `"bsc"`. This matters because a single wallet in TRES Finance often holds a native token on several chains, for example ETH on Ethereum and ETH on Arbitrum, and the skill uses the `chain` field to compare those balances chain by chain.